**Joining desktop app telemetry to the company directory**

Daniel builds usage dashboards for a design firm whose staff use Claude Desktop and Cowork through a Claude apps gateway. He wants to line up telemetry records with the people in the firm's identity provider (IdP), the service that handles employee sign-in, and he has been keeping a lookup spreadsheet by hand.

The field he needs arrived in Claude Code 2.1.274 (September 17, 2026). That release added `enduser.sub` to the telemetry that Claude Desktop and Cowork send through a Claude apps gateway. Its value is the IdP subject, the identity provider's identifier for the user.

Daniel can group or join his records on `enduser.sub` and match them against the subject values in the IdP. The addition covered those two apps specifically, and it applied to telemetry that passes through the gateway.